For three hours, an agent on Claude Fable 5.2 audits a retailer's product catalog. Its closing message says that "the second mapping issue is fixed," and the merchandiser who receives it has no idea which mapping or which issue.

Early testers rated Claude Fable 5.2's writing above Claude Fable 5.1's and similar in clarity to Claude Opus 5.5's. The gap here is one of context. After long agentic work, the person reading the final report usually hasn't seen the tool calls or the files behind it, so the report needs to make sense on its own.

Where Claude Fable 5.2 writes final reports or handoffs, add system prompt text that says so. Anthropic's suggested "Communicating clearly" section tells the model to write self-contained messages for an intelligent but low-context reader. Adjust it to your readers and your product.